**Letting Claude fetch the numbers itself**

Every quarter, Lena pastes figures from several data services into a Claude chat before asking for a company memo. The pasting is slow, and she worries that some of her numbers are already out of date.

Connectors remove that step. A connector gives Claude access to a financial data provider, so the memo is built on current data and nobody has to gather metrics by hand from multiple sources. Connectors are the required context for Claude's investment memo workflow. To find them, Lena opens her Claude settings and browses the connector library for tools from trusted financial partners.

Two conditions apply. The workflow uses capabilities available to Claude Enterprise customers, and a financial data connector may require an existing subscription or license with the underlying provider.